`fetch-reference.js` is the script that gathers reference data for the fraud-detection skill in Anthropic's Claude for Healthcare plugin. It pulls NCCI, PFS RVU (Physician Fee Schedule relative value units), LEIE, revoked/opt-out lists, MCD coverage, Part B/D/DME benchmarks, ownership data and 51-state Medicaid policy text into a versioned database, `reference.duckdb`. All of the data is public and reproducible, and REFERENCE-DATA.md documents it. A one-time run looks like this:

```bash
node scripts/fetch-reference.js 2026q3
```